An architecture firm's drafting assistant keeps company standards and each project's working notes in one pile. Finished projects can't be retired without touching the standards, and any session can edit everything.

Claude Managed Agents lets a session attach several memory stores (beta; persistent document collections), up to 8, and splitting makes sense when parts of memory have different owners or access rules. Three patterns are common:

- **Shared reference:** one read-only store of standards, conventions or domain knowledge, attached to many sessions and separate from each session's own read-write store.
- **Product structure:** one store per end user, team or project, all under a single agent configuration.
- **Lifecycles:** a store that outlives any one session, or that is archived on its own schedule.

The firm lists two entries in `resources` at session creation: standards with `"access": "read_only"` and the project's store with `"access": "read_write"`.